**Examining the text behind a flag**

An administrator handling a Safety Case on Claude Models on Google Cloud (Anthropic managed) may need to see what a flagged message said. The prompts and responses of flagged messages are read with `GET /v1/compliance/review/items/{id}` in the Safety Cases API, whichever workspace of the organization they came from. Google Cloud IAM allows that call for callers who have `complianceReviewItems.get` and returns HTTP 403 otherwise. Of Admin, User and Viewer, only Admin (`roles/claude.admin`) bundles it.